Tomás, a freelance developer, has a project that needs to go online with a small database and some storage. Before starting, he wants to know which setup actions Claude can actually call on the hosting side.

The Nimbus Land plugin in the Claude marketplace lists these deployment and setup tools:

```
deploy_app
deploy_source
detect_source
create_source_upload
connect_repo
add_sqlite_database
add_volume
```

For his database and storage, the names to note are `add_sqlite_database` and `add_volume`. The list includes `connect_repo`, though the plugin's listing says no Git repository is needed to deploy. The listing also says that tools that change things ask first, so Tomás should expect a prompt before any change is made.